**The Interactive badge in Claude's Connectors Directory**

The Interactive badge marks connectors that can render a live interface inside a Claude conversation. Connectors let Claude access a person's apps and services, and the Connectors Directory lists the available ones. A connector carrying this badge can display things such as dashboards, task boards, and design tools directly in the chat. Only some connectors are interactive, so the badge is the way to tell them apart.